**Agent SDK Workshop: setup steps**

The Agent SDK Workshop (`anthropics/agent-sdk-workshop`), hands-on material for the Claude Agent SDK for Python, is set up in five steps: clone and enter the repository, install dependencies with Python 3.10+, set the API key, verify, and run the first exercise.

```bash
git clone <repo-url> agent-sdk-workshop
cd agent-sdk-workshop
pip install -r requirements.txt
cp .env.example .env
# edit .env: paste your key after ANTHROPIC_API_KEY=
./workshop check
./workshop demo
```

Here `<repo-url>` stands for the repository's address. On Windows, the workshop commands take a `python` prefix, for example `python workshop check`.